**Highest role in the org, still refused. Bug?** *I own our Claude Enterprise organization and tried to edit Claude's instructions for Claude Tag in claude.ai. It wouldn't accept the edit.*

If Claude Tag read-only mode is on, that is the intended behavior. The mode is an organization setting that makes claude.ai and Slack refuse certain manual changes from any person, and organization owners get no bypass. Changing setting values such as instructions is one of the restricted kinds.

What ownership does give you is control of the mode itself: you can turn it off in claude.ai. While it is off, nobody's manual changes are refused until an owner turns it back on. The related Claude Tag API is in beta and limited to Claude Enterprise organizations.